**4,096 or 16,384 characters: which limit applies**

How much MCP (Model Context Protocol) text gets through in the TypeScript Claude Agent SDK depends on how it reaches the model. The figure of 16,384 characters, set in release 0.3.295, is where tool descriptions loaded through tool search are cut. The figure of 4,096 characters, set in release 0.3.296, is the default limit for server instructions and for tool descriptions sent up front. Each replaced a value of 2,048, and each covered in-process SDK servers as well.